**We have several Claude Console orgs on one email domain. Which one does a new hire land in at signup?**

The new hire picks. With organization discovery, someone who signs up for the Claude Console using a business email address is offered the discoverable organizations that match it. If multiple organizations share the same email domain and are all discoverable, the person sees all of them and can choose which one to join.

An organization becomes discoverable when an Admin turns on the Discoverable toggle for the domain on the Security page. Organizations with single sign-on (SSO) enabled can't use discovery. The new hire can also continue with a personal account instead of joining.